**Our Claude bill keeps climbing. Most of it comes from a nightly job that loops over the Messages API one call at a time. Is there a cheaper way to run it?**

Move that job to the Message Batches API. Rather than sending each Messages API request and waiting for its immediate response, you hand Claude many requests together and they are processed asynchronously, meaning the answers arrive later instead of on the spot. In exchange, costs drop by 50 percent and throughput goes up compared with the one-at-a-time loop. The trade-off is waiting time: most batches finish in less than 1 hour, and a batch expires if its processing isn't complete within 24 hours. A nightly job with no one waiting on individual replies fits that pattern.